Model support for workload authorization grants (WAG), the request-only Claude API beta that lets a Claude Managed Agents agent call an OAuth-protected MCP server as itself, spans five model families:

- **Fable:** `claude-fable-5-2`, `claude-fable-5-1`, `claude-fable-5`
- **Mythos:** `claude-mythos-5-2`, `claude-mythos-5-1`, `claude-mythos-5`, `claude-mythos-preview`
- **Opus:** `claude-opus-5-6`, `claude-opus-5-5`, `claude-opus-5`, `claude-opus-4-8`, `claude-opus-4-7`, `claude-opus-4-6`, `claude-opus-4-5-20251101`
- **Sonnet:** `claude-sonnet-5-6`, `claude-sonnet-5-5`, `claude-sonnet-5`, `claude-sonnet-4-6`
- **Haiku:** `claude-haiku-5-5`, `claude-haiku-4-5-20251001`